Voyage AI's `input_type` argument tells an embedding model which role a text plays in retrieval. Corpus texts get `"document"` and search text gets `"query"`. The model then prepends a special prompt to the text before embedding it, which can yield better dense vector representations and better retrieval quality. For any retrieval use case, including RAG (retrieval-augmented generation), do not omit the argument and do not pass `None`. In Python with the `voyageai` package:

```python
import voyageai

vo = voyageai.Client()

articles = ["Rivers provide water and habitat.", "Photosynthesis produces oxygen."]
doc_embds = vo.embed(articles, model="voyage-4", input_type="document").embeddings
query_embd = vo.embed(["How do plants make oxygen?"], model="voyage-4", input_type="query").embeddings[0]
```